`inferenceCredentialHelperTtlSec` sets how long Claude Desktop on third-party (3P) keeps the output of a credential helper. The value is a number of seconds. For that period the app holds the helper's output in memory; when the time runs out, it discards the output and fetches it again.